A pizza chain's ordering bot calls tools to check the menu and delivery zones. Its response handler was written for Claude Haiku 5.5 with reasoning switched off, and it knows only two kinds of content: text and tool calls. After a trial switch to Claude Sonnet 5.5, thinking blocks appear in the responses even though reasoning was supposedly off there too.

The two Messages API values for `thinking.type` cover different ground. With `"disabled"`, which Claude Haiku 5.5 accepts, Claude doesn't think at any point in the turn, and the response has only text and tool calls. With `"between_tools"`, the value for Claude Sonnet 5.5, Claude skips just the up-front thinking, and progress updates still come as thinking blocks.

A model accepts at most one of the values, so the fix is in the handler: let it tolerate thinking blocks. Both models require `high` effort or lower for these values.